Out of habit, the developer of a restaurant menu translator starts ticking his own role as administrator in the AWS key wizard, then reaches for the **Other AWS accounts** box to type in Anthropic's account. The key is meant to encrypt the app's Claude data.

For customer-managed encryption keys (CMEK) with AWS KMS, all of those stay empty. No key administrators are selected, because the CMEK key policy already gives the AWS account full admin control. No key users are selected and nothing goes under **Other AWS accounts**, because the same policy grants the access that's needed.

The real work happens at **Edit key policy**: click **Edit**, replace the entire policy with the CMEK key policy, click **Next**, then **Finish**. Afterward he opens the new key under **Customer managed keys** and copies its ARN for whoever adds the key in Claude.